The golden set, an eval's collection of cases with their expected answers, is a poor place to copy few-shot examples from. Pasting from it is a common cause of label leakage, where the model being evaluated can see the expected answer or a close paraphrase. Few-shot examples are only one route in an eval of a Claude API application. The answer can also surface in the prompt, in the system message, in a tool description, or in a file that the agent can read.